A freelance contractor inherits a gym chain's iPhone app, where the embedded support assistant opens web addresses by issuing a command. Before adding more links to class schedules, she wants to know whether to keep building on that approach.

The command is `openURL`, and the virtual-agent iOS troubleshooting guide in the partner-built Zoom plugin, found in Anthropic's knowledge-work-plugins repository, labels it deprecated. The issue appears there as "Deprecated `openURL` Command Drift."

According to the guide, command-based URL opening should be treated as a fallback. The preferred route is DOM links, meaning links in the page itself, and `window.open`, combined with delegate-driven routing, in which the app's delegate decides where the address goes.

So the contractor builds the new schedule links as DOM links or `window.open` calls, routes them through the delegate, and leaves `openURL` in a fallback role only.